**First thing each morning I open every client's ad account to see if anything broke overnight. Is there something in Whatagraph Marketing that handles that?**

There is: daily-check, which the Whatagraph Marketing plugin for Claude describes as a morning check of every client's ad accounts. It compares yesterday with the recent average, and it looks for spend that is moving without results, campaigns that stopped delivering, and cost per result outside its range. Because it covers every client's accounts, one check spans the same ground as your account-by-account round, with yesterday's performance as the thing being measured.